**New to MCP here. I want to be told when a particular resource changes. An older tutorial uses `resources/subscribe`. Is that still the way?**

Not under SEP-2575, the Model Context Protocol proposal created 2025-06-18, which removes `resources/subscribe` and `resources/unsubscribe`. Resource subscriptions are inherently stateful, since the server has to remember which resources each client subscribed to. In their place, you send a `subscriptions/listen` request and declare the resources in its `notifications` param, listing their URIs in the `resourceSubscriptions` string array. The server then sends `notifications/resources/updated` on that listen stream for matching resources. This SEP is Final and preserved as a historical record; the current MCP specification has the authoritative requirements.